A two-person HR team at a growing clinic network covers hiring, reviews, and pay analysis. They like the idea of saved instructions for each task in Claude, but neither has time to write them all from scratch.

The Human Resources plugin for Claude adds a whole set of HR skills in one step. A skill is a saved set of instructions for one task, and the plugin's skills span recruiting, onboarding, performance reviews, compensation analysis, and policy guidance. After clicking Add on the plugin, either of them can use its skills in any chat by typing / and the skill's name, for example /policy-lookup. If the team does a task its own way, they can customize the plugin so its skills follow their process. Decisions about people remain with the team.